Get Bundle is an endpoint in the Claude API's beta organization API that retrieves a single Claude Tag Bundle, meaning a named set of access that Claude can use in a Slack channel or workspace. Its method and path are:

```
GET /v1/organizations/claude_tag/bundles/{bundle_id}
```

The caller names the Bundle in the `bundle_id` path parameter. The response describes the Bundle but leaves out what the Bundle grants.